**`onAuthComplete` in the Zoom plugin's auth listener**

`onAuthComplete` is the private member of the `AuthServiceEventListener` template in the Zoom plugin's Windows Meeting SDK guide (`anthropics/knowledge-work-plugins`). The constructor receives a function pointer, `void (*onComplete)()`, and stores it there. `onAuthenticationReturn` calls it only when `ret == AUTHRET_SUCCESS` and the pointer is non-null. For any other result it logs the failure with the value of `ret`.

```cpp
AuthServiceEventListener::AuthServiceEventListener(void (*onComplete)())
    : onAuthComplete(onComplete) {}

void AuthServiceEventListener::onAuthenticationReturn(AuthResult ret) {
    if (ret == AUTHRET_SUCCESS) {
        std::cout << "[AUTH] Authentication successful!" << std::endl;
        if (onAuthComplete) {
            onAuthComplete();
        }
    } else {
        std::cout << "[AUTH] Authentication failed: " << ret << std::endl;
    }
}
```